# Before comparing old and new numbers: a Claude Enterprise baseline memo

A Claude Enterprise integration that called the legacy Usage and Cost API with an Analytics API key has to move. The endpoints `/v1/organizations/usage_report/messages` and `/v1/organizations/cost_report` are not available to Claude Enterprise organizations. Their destination is the Usage and Cost Analytics API, which is in beta. The legacy calls carried no beta header, whereas each new request needs `anthropic-beta: analytics-usage-cost-2026-08-24`.

Archived legacy figures make a poor baseline for the new ones, for three reasons.

**Product coverage is wider.** The legacy messages usage report leaves out some Claude products, such as Claude Code in the terminal, Cowork and text chats in Claude. The Analytics API includes them, so totals for the same period can be higher.

**New row types and metrics appear.** Code execution was never in the legacy usage report. It now arrives as usage rows whose `model` is `null`. Rows also carry `total_tokens` and `requests`, and there is no legacy request count to compare against.

**Empty values are written differently.** For these Claude Enterprise integrations, `workspace_id` and `api_key_id` come back `null`. The general migration change, in which the default workspace gets its real `workspace_id` instead of `null`, doesn't apply to them. The geo and tier change does apply: usage that the legacy report marked `inference_geo: "not_available"` and `service_tier: "standard"` because it had no geo or tier now has `null` in both fields. A saved filter of `inference_geos[]=not_available` continues to match the rows without an inference geo.

A join between archived and new tables should map these placeholders first and treat the migration date as a break in the series.